**Repositories related to anthropics/claude-plugins-community**

The README of anthropics/claude-plugins-community, the deprecated GitHub repository of community-contributed plugins for Claude Cowork and Claude Code, ends by listing two related repositories. One is anthropics/claude-plugins-official, described as holding "Anthropic-maintained plugins". The other is anthropics/knowledge-work-plugins, described as holding "role-specific knowledge-work plugins". Both are hosted on GitHub under the anthropics account.